"Skills explained," Anthropic's guide to Claude's agentic building blocks, compares how long each one persists. Its table says that Skills persist across conversations, whereas a prompt lasts a single conversation. Projects persist within the project, and subagents persist across sessions. MCP, the Model Context Protocol that links Claude to external tools and data, is listed as a continuous connection.